**Q: Last I checked, computer use was experimental. What's its status now, and on which platforms?**

Computer use is stable on all seven platforms that offer it:

- Claude API
- Amazon Bedrock
- Amazon Bedrock (bedrock-runtime)
- Claude Platform on AWS
- Claude Models on Google Cloud (Anthropic managed)
- Claude Models on Google Cloud (Google managed)
- Microsoft Foundry

A few related pieces still carry a beta label. The computer toolset class in the Python and TypeScript SDKs is in beta, and the earlier `computer_20251124` tool version requires a beta header. Separately, the `computer_toolset_20260801` toolset isn't currently available in Claude Managed Agents.